`contact_center:read:list_system_statues:admin` is the granular OAuth scope given for the Zoom Contact Center endpoint "List system statuses". The last word of the resource is written "statues", not "statuses", even though the endpoint name uses "statuses". That spelling appears in the Agent Statuses table of the granular scopes reference that ships with the Zoom plugin in Anthropic's knowledge-work-plugins repository. The other Agent Statuses scopes in the same table use the resource `system_status`.